**Letting a non-owner add a credential to an agent proxy profile**

Sometimes the person who holds a credential is not an organization owner, yet the credential belongs in a Claude Code agent proxy profile. The owner can handle this by generating a link that works once and lets that teammate submit the credential into the chosen profile. This is the agent proxy credential provisioning link. To see when one was made and for which profile, read `link_id` and `profile_id` (a value like `"capp_01HX..."`) on the Compliance API activity `ccr_agent_proxy_provisioning_link_generated`, returned by `GET /v1/compliance/activities`.